A systems analyst at a law firm is setting up legal plugins for several groups. Each group stores its work in a different system, and some systems will not be hooked up for weeks. She needs to know how to change what a plugin talks to and what happens in the meantime.

In Anthropic's Claude for Legal, a connector gives Claude the ability to read from and, where scoped, write to a team's data. Connectors are swapped by pointing the plugin's `.mcp.json` file at the team's own tools: a CLM (contract lifecycle management system), DMS (document management system), e-discovery platform, launch tracker or HRIS (HR information system). For the systems still waiting, the README says skills fall back gracefully when a connector isn't configured, with "no silent no-ops."